Upgrading an unfamiliar charting library, Lukas expects to spell out each step for Claude Code: open this file, now look up the new version online, now compare the two. He has started drafting a long numbered checklist as his prompt.

He can state the goal instead. Claude Code has tools, capabilities it calls while working, including a file-reading tool, a web search tool and many others. It uses semantic understanding to determine when to call a tool and how to use the output. Given a request like "update our charts to work with the new library version," Claude Code judges whether reading a source file or searching the web would move the task forward, then works out what to do with the result. Lukas can still steer it or add context if he wants a particular file checked.